**Inline `<svg>` or something else?**

Copying a model's `<svg>` markup directly into the document is not an option when building a page by hand for a `claude-api` skill eval or hillclimb run. The sandboxed `<iframe>` is not the answer either, because that container is the one prescribed for model-written HTML. A chart, icon or diagram that a model wrote as SVG may be displayed in just one way, which is as an `<img>` element.